**How to build the opening pages of an initiating-coverage report**

These steps follow Task 5 (Report Assembly) of the initiating-coverage skill, part of the equity-research plugin in Anthropic's financial-services repository. Task 1 of the skill supplies a company research document in markdown, and Task 4 supplies the chart images. Step 6 of Task 5 marks one requirement as critical: the output is an actual DOCX file, not markdown.

1. Begin Phase A by creating the DOCX document and setting up professional styling for fonts, headers and footers.
2. Create Page 1 for the Investment Summary, and leave its text until all analysis is complete.
3. Add a Table of Contents placeholder, which ends Phase A.
4. Move to Phase B and add the level 1 heading "Investment Thesis & Risks". Extract the Risk Assessment from the Task 1 markdown, strip marks such as `##` and `**`, and add the text as Word paragraphs, split by blank lines.
5. Add a level 2 heading, "Investment Thesis", and write 800-1,200 new words that draw on all the analysis.
6. Build Company 101, the company background on pages 6-17. Insert one chart for every 200-300 words of text, and place each chart immediately after the paragraph that discusses its topic. Company 101 should hold 8-12 charts, and the aim is dense, visually rich pages with 60-80% coverage.

Check the result before moving on. At the end of Phase B, pages 6-17 should be complete, at about 12 pages and 6-8K words, with 8-12 charts embedded.